After moving its scheduled jobs to a new host, an online tutoring platform finds that its log check ends with exit status `2`. The job is `axt-verify`, Anthropic's open-source verifier for the Access Transparency transparency log (beta), and status `2` means a usage or configuration error.

Four causes are worth checking in turn:

- A flag is missing or malformed.
- `ANTHROPIC_COMPLIANCE_ACCESS_KEY` is not set. The verifier reads the Compliance Access Key only from this environment variable.
- The API rejected the key with `401` or `403` before any checkpoint, the log's signed statement, had verified.
- The state file cannot be read, or it belongs to another origin, the fixed string that identifies one organization's log.

A complete invocation looks like this:

```bash
export ANTHROPIC_COMPLIANCE_ACCESS_KEY="<your Compliance Access Key>"
axt-verify --org 25f6429a-3293-49bf-afed-cb312911554b \
  --state /var/lib/axt-verify/25f6429a-3293-49bf-afed-cb312911554b.state \
  run
```